`%ProgramData%\Microsoft\Windows\WER\ReportQueue` is one example of a place where Windows can keep earlier dumps of Claude Desktop on third-party (3P). Windows Error Reporting can make these dumps of the app's memory when it crashes or stops responding, and they can hold conversation text or a credential. To remove them from that folder, delete the subfolders that have `Claude` or `claude.exe` in their names.